**Q: Debugging a Claude Managed Agents session with a research subagent that gave a weird result. The session's event stream shows it starting, then ending, with almost nothing in between. Am I dropping events?**

What you describe is the expected view. In Claude Managed Agents (beta), the session-level stream at `/v1/sessions/{session_id}/events/stream` is the **primary thread**, and it is deliberately condensed. It covers every thread in the multiagent session, but for subagents it shows only the start and end of their work, along with blocking events such as tool permission requests.

The detail lives in the research subagent's own **session thread**. Each agent works in one, and that is where you examine a specific agent's activity. Use the primary thread for the overview and for requests that block progress, and open the subagent's thread to see how it reached its result.